**Adding examples alongside a style description**

Example replies supplement a style description in a Claude prompt. In a Claude Academy tutorial for Claude Platform, a coffee company used Claude to draft review replies in the voice of Sam, its roaster. The description alone ("Write two or three short sentences of plain text, signed Sam. Keep it friendly and down to earth.") produced a friendly reply that said more than Sam would. The company kept the description and added four of Sam's real replies, each with the review it answered. Claude's next reply sounded like Sam.